**Q: What do I import for Zoom Component View in JavaScript, and how do I get a client object?**

Import `ZoomMtgEmbedded` from `@zoom/meetingsdk/embedded`, then call its `createClient()` method:

```javascript
import ZoomMtgEmbedded from '@zoom/meetingsdk/embedded';

const client = ZoomMtgEmbedded.createClient();
```

These two lines open the example in the "Custom Meeting UI (Web)" guide of the Zoom plugin, a partner-built plugin in Anthropic's anthropics/knowledge-work-plugins repository. Component View is the Zoom Meeting SDK option that the guide recommends when a real Zoom meeting should render inside your page layout. The resulting `client` is the object on which the example later calls `client.init` and `client.join`, and the guide's flow creates one such instance in the browser.